The Code Modernization plugin for Claude Code does not edit legacy source code. Its commands write only to `analysis/<name>/` and `modernized/`, where `<name>` is the label the user chose for the system. One exception exists: a build check writes build output wherever the build normally puts it. Each command also refreshes `analysis/<name>/REPORT.html`, a single page holding everything found so far, which can be opened or shared.